"I just want help with the money side," says the owner of a small bakery who wants reusable instructions for Claude but cannot decide what to put in them. Anthropic's guide to creating Skills (custom instructions stored in a SKILL.md file), dated November 19, 2025, makes this the first step: before writing anything, clarify what problem the skill solves.

The guide offers four questions. What specific task does the skill accomplish? What triggers should activate it? What does success look like? What are the edge cases or limitations?

It also contrasts two goals. "Extract financial data from PDFs and format as CSV" beats "Help with my finance stuff" because it specifies the input format, the operation and the expected output. Strong skills, in the guide's account, address concrete needs with measurable outcomes, so the baker should pick one such need.